**Renewing a saved sign-in in the Claude Desktop Code tab**

A local, WSL, or SSH session in Claude Desktop's Code tab sometimes needs a new saved sign-in, and the control for that is labeled **Sign in again**. It can be found in two places. One is a banner across the top of the tab whose text begins `Sign in again to use Claude Code`. The other, where you click and then complete the sign-in, is the card titled `Sign in again to continue`.